Superior reasoning, reliability and a natural conversational tone are the three qualities that Anthropic's case study gives as one support platform's reasons for choosing Claude. A switch made during a competitor outage tested them. Afterward, co-founder John Wang called the reasoning "significantly better" and the tone "much more natural even out of the box," and said the performance had the company reevaluating its whole model infrastructure. Wang's company is Assembled, a support operations platform.